**I'm in-house employment counsel, and HR just passed me a complaint about one of our managers. Am I right that investigation-open in the claude-for-legal employment plugin is meant for this moment, when the thing has only just landed?**

Yes. The description of the `investigation-open` skill in the `employment-legal` plugin of Anthropic's claude-for-legal repository says to use it "when a complaint or allegation comes in and the attorney needs to stand up a privileged investigation workspace." A newly arrived complaint about a manager fits that, and the skill's own example is a harassment complaint filed against a manager in the Austin office. Running it handles intake, produces the sources checklist and creates the investigation log.